`msg_type: 12` is the keep-alive request in Zoom RTMS, according to the RTMS lifecycle guide in the partner-built Zoom plugin (anthropics/knowledge-work-plugins). It arrives on both of the client's connections, the signaling WebSocket and the media WebSocket. The reply is `msg_type: 13`, sent back on whichever socket delivered the request and carrying the same `timestamp` value. On the signaling socket the guide handles it this way:

```javascript
case 12:  // Keep alive request
  signalingWs.send(JSON.stringify({
    msg_type: 13,
    timestamp: msg.timestamp
  }));
  break;
```